Telling an audit client why a submitted document is incorrect, with detailed guidance attached, is a job that Claude handles by automatically drafting a formal note. The requirement, according to AJ Yawn, the partner leading product and innovation at the firm, was that the experience had "to act like a seasoned auditor." The feature is part of the document request tool built by the accounting firm Armanino.